Identical `previous_value` and `current_value` fields can appear in the Claude Compliance API feed even though a region's Cloud Storage bucket really changed. For bucket changes, those fields hold the numbers of the Google Cloud projects that contain the old and new buckets, so two buckets in a single project yield the same number twice. Entries of this kind have the type `"storage_bucket"` and belong to the `updates` array of a `platform_google_managed_project_data_controls_updated` activity returned by `GET /v1/compliance/activities`.